**Channel manager permissions in Claude Tag**

A Claude Tag channel manager configures only the Slack channels assigned to them. There they can create an access bundle for the channel, edit credentials or plugins in a bundle created for it, and set the default model, repositories, channel instructions, and **How Claude participates**. They can't pair a workspace or edit a bundle's repositories, domains, or instructions. Adding or changing channel rules, setting guest channels to **Full access** or back to **Inherit**, changing other scope page settings such as the **Enable Claude Tag** switch, and adding another channel manager are also outside the role.